Plugin uninstall in Claude Code began removing more files in version 2.1.326, released on November 16, 2026. It also deleted the files extracted from the plugin's MCP bundles, which are the `.mcpb` and `.dxt` files. One exception applied: when another plugin used the same bundle, the uninstall left the extracted files in place.